**Q: I moved from litigation to an in-house commercial role, and the Legal Builder Hub's profile still describes my old job. How do I update it?**

You have two options in the Legal Builder Hub plugin from Anthropic's claude-for-legal repository. You can edit the practice profile directly; it is the file `~/.claude/plugins/config/claude-for-legal/legal-builder-hub/CLAUDE.md`. Or you can re-run the cold-start interview, the first-run command that asks about your practice type, industry, team size, and tooling comfort, with the `--redo` flag:

```
/legal-builder-hub:cold-start-interview --redo
```

The hub re-reads the profile on every run of `/legal-builder-hub:registry-browser` and `/legal-builder-hub:related-skills-surfacer`, so future skill recommendations draw on the updated version.